**I just finished my first Claude plugin and would love to get it listed. I fork anthropics/claude-plugins-official and open a pull request, right?**

No, don't open a pull request there. The README of anthropics/claude-plugins-official says that pull requests to the repository are not monitored, and it tells third-party developers not to open one. All plugins are now submitted at claude.ai/directory/manage, which is also where you manage your plugin. Plugins accepted through claude.ai/directory/manage are served across Claude products. The README gives one more reason to skip the pull request route: the repository's `marketplace.json` file is being reduced to Anthropic's own plugins.